# Change review: replacing the bundle on a Claude Tag channel rule

**Context.** A Claude Tag channel rule for `inc-*` attaches one bundle of access to matching Slack channels and sets a self-hosted environment. An Owner wants a new bundle in its place, with the environment unchanged.

**Proposed plan**

1. Open each incident channel's page and edit its rule.
2. Remove the old bundle.
3. Add the new bundle.
4. If anything goes wrong, delete the rule to return to the earlier environment.

**Comment on step 1.** A channel has no rules of its own. Its **Claude's access** table does show rule-attached bundles as rows beside directly added ones, but changing them means editing the rule. Open the rule from the **Channels** tab under **Claude's access** at `claude.ai/admin-settings/claude-tag`. Its **Matching channels** section lists the channels on that tab whose names match. If another rule also matches, note that rules for all workspaces and rules on the channel's workspace attach their bundles together.

**Comment on steps 2 and 3.** Reverse them. An environment requires at least one bundle on the rule, and removing the last bundle, from any page, takes the environment with it. Use **Add bundle** on the rule's page first, then remove the old bundle.

**Comment on step 4.** **Delete rule**, which an Owner finds in the page's **⋮** menu, does remove the environment, but it removes the whole rule too. To stop using only the environment, choose **Inherit** on the rule's page. A self-hosted environment picked in the **Environment** field on that page saves immediately. If the rule must be rebuilt, the **Add a channel rule…** dialog offers the same field.

**Revised plan.** Open the rule's page, add the new bundle, remove the old one, and use **Inherit** if the environment has to be turned off.